**An import blocked by an unfinished download**

Claude Desktop on third-party (3P) can't import a claude.ai export until the computer holds a version of the Claude CLI binary, its helper program, that is able to do the import. While no such version is present and the download is incomplete, the wizard stops with a message. When you fetch the export by signing in, you may see it as early as the click on **Fetch export**, beneath the heading **Couldn’t fetch your export**. The message reads "The import can’t start until a one-time download finishes".